**Q: Claude Code told me my `gopls-lsp` plugin is active, so the Go language server should be running already, right?**

Not necessarily. The message `Plugin is now active.` tells you the install finished. The language server behind a code intelligence plugin starts later, the first time Claude edits a file with one of the extensions the plugin handles. With `gopls-lsp`, that means `gopls` launches on Claude's first edit to a matching Go file.

To trigger it, ask Claude to introduce a type error in a Go file and then fix it, and watch for a diagnostics line under the edit. This applies to terminal sessions, because Claude Code doesn't start plugin language servers in cloud sessions.